**API key or access token for sensitive actions in a Claude Console org? Which one?**

Use an access token. On January 7, 2027, the default changed: API keys lost the ability to perform sensitive actions in a Claude Console organization, and inviting members is one example of such an action. You may still see organizations where an API key works for this. That is because of a setting that lets API keys perform sensitive actions, which Anthropic turned on for most organizations whose keys had recently done so. That setting also lets API keys manage admins, so an admin should check it.